The build finishes cleanly, but when a freelance contractor launches his client's webinar recorder, Windows refuses to run it and reports "sdk.dll not found".

With the Zoom Meeting SDK for Windows, the cause is that the SDK's DLLs were never copied to the output directory. The Windows reference in the Zoom plugin, which lives in Anthropic's knowledge-work-plugins repository, solves this with a Post-Build Event, a command that Visual Studio runs after the build. In the project properties, under Build Events, he opens Post-Build Event → Command Line and enters:

```cmd
xcopy /Y /D "$(SolutionDir)SDK\$(PlatformTarget)\bin\*.*" "$(OutDir)"
```

The command copies the contents of the SDK's `bin` folder for the current platform target into `$(OutDir)`, the output directory. After the next build, `sdk.dll` and the other SDK DLLs are there when the recorder starts.